An in-house lawyer at a logistics company owes the general counsel an update on a warehouse lease lawsuit this afternoon. She has been busy with other cases and needs a full read on this one first.

The `matter-briefing` skill is built for that moment. It belongs to the litigation-legal (Litigation Counsel) plugin in Anthropic's claude-for-legal GitHub repository, and it produces a deep briefing on a single litigation matter, ready before a GC update or a call with outside counsel. The briefing covers five things: the matter's current posture, what has changed, the next deadline, open questions, and a risk re-assessment check that asks whether the logged `risk:` field still reflects reality.

She runs `/matter-briefing` followed by the matter's slug, the short name it is filed under. Like every output of the plugin, the result is a draft for attorney review, not a legal conclusion.